Claude Tag is the better fit when several people give Claude work and steer it together in a Slack channel. In that situation, use it in place of a Claude Code project, which is one ongoing conversation where Claude coordinates a stream of related work for you through threads. Projects is in public beta on Pro, Max, Ultra, Team, and Enterprise plans.